`CLAUDE_CODE_EFFORT_LEVEL` accepts two special values in Claude Code besides the levels `low`, `medium`, `high`, `xhigh` and `max`. Those values are `auto` and `unset`. With either one, Claude Code leaves the effort level out of its requests, and the API applies its own default for the model in use.

```bash
export CLAUDE_CODE_EFFORT_LEVEL=auto
claude
```